Enterprise Frontier Safeguards (EFS) on Google Cloud's Agent Platform is a beta offering for Claude models that keeps encrypted copies of the prompts and responses it covers. Those copies are held in Cloud Storage buckets, and the buckets belong to the customer's own Google Cloud project. The storage applies to traffic that EFS covers. Google's EFS documentation gives the supported models and the enrollment steps.